# Life cycle of an `anthropic_beta_memory_store`

This timeline follows one memory store, a container for agent memories, as the Anthropic Terraform provider sees it.

**Creation.** The provider's sample configuration sets `name` and `description` and nothing else:

```terraform
resource "anthropic_beta_memory_store" "example_beta_memory_store" {
  name        = "team-runbooks"
  description = "Runbooks the agent reads before acting and extends with what it learns."
}
```

The read-only `created_at` attribute records the moment of creation in RFC 3339. At this point `archived_at` is `null`.

**Active use.** Memories in the store can change without any effect on `updated_at`. That RFC 3339 timestamp moves when someone changes the store's `name`, `description` or `metadata`.

**Archiving.** Once the store is archived, `archived_at` holds the time of archiving in RFC 3339, and `updated_at` moves as well. There is no way back, because archiving can't be undone.

**After archiving.** New sessions can no longer attach the store. Creating or updating its memories is blocked, and so is updating the store itself. Four actions remain: reading its memories, deleting its memories, redacting their versions, and deleting the store.

**Deletion through Terraform.** Either destroying or replacing the resource deletes the memory store, and Terraform refuses both while `deletion_protection` is `true`. The sample above omits the argument, so it gets that default. The argument has to be set to `false`, and that change applied, before the destroy or replace can go ahead:

```terraform
resource "anthropic_beta_memory_store" "example_beta_memory_store" {
  name                = "team-runbooks"
  description         = "Runbooks the agent reads before acting and extends with what it learns."
  deletion_protection = false
}
```